**Q: A researcher on my team mentioned "auto mode" in Claude Science. I thought Claude always asked before each action there. What is it, and can I see when it was allowed?**

Auto mode changes who approves. In auto mode in the standalone Claude Science desktop app, Claude approves its own actions instead of asking the member to approve each one. An organization setting lets members use auto mode.

To see when that setting changed, use the Claude Compliance API. `GET /v1/compliance/activities` returns `ClaudeOrganizationSettingsUpdated` activities, and the change appears in their `updates` array as type `claude_science_auto_mode_enabled`:

```json
{
  "type": "claude_science_auto_mode_enabled",
  "current_value": true,
  "previous_value": false
}
```

Both value fields are optional and can also be null.